The number 200000 is what Claude Haiku 4.5 and Claude Sonnet 4.5 each see as their total capacity, because both have a 200k-token context window available to a request. It arrives in a tag that the Claude API, not the developer, places in the system prompt: `<budget:token_budget>200000</budget:token_budget>`. Tokens from images are included in the figure. This value is the token budget of context awareness, a feature exclusive to those two models. Claude Sonnet 4.5 has been retired on platforms that Anthropic operates.